Hired to extend a membership system for a sports club, consultant Yuki opens the project and sees data code full of `Session` and `UnitOfWork`. She wonders whether a Claude plugin for this framework has anything specific to that style of data access or only general guidance.

It does. The Dx Xaf plugin in the Claude marketplace, built for DevExpress XAF (eXpressApp Framework), includes `devexpress-xaf-business-logic-xpo`. This skill covers CRUD (create, read, update, delete) and business logic patterns specific to XPO, an ORM (object-relational mapper), in XAF applications. Its topics include `UnitOfWork`, `Session`, `XPCollection`, and `XPQuery`.

The skill is a sub-skill of `devexpress-xaf-business-logic`, the broader skill for CRUD operations with `IObjectSpace`. It comes with a condition: its description says to load it when the XPO ORM is detected. Yuki's project uses XPO, so the condition is met.